Documentation is sometimes read by an AI model, and Claude Platform supplies two formats for that case. If Claude needs a concise guide to the API, the API primer for Claude ingestion fits. When a large language model (LLM) needs an index of the documentation, llms.txt is the LLM-optimized choice. Together they form the resources for AI ingestion, listed separately from learning resources such as Courses and the Claude Cookbook.